**Q: Opening our Sign in with Claude app to outsiders only adds access, doesn't it? Anthropic hasn't approved it yet.**

Before approval, it can take access away. When you open an unapproved OAuth app to other people in the Sign in with Claude beta, members of your organization who aren't test users lose sign-in. Until Anthropic approves the app, only test users can sign in.

You can keep up to 10 members signing in by adding them as test users in the same save that opens the app. For an app that Anthropic has already approved, the result differs: anyone can sign in after a few minutes.